**Q: I've built plenty of chat bots and would rather hear about the traps up front. What tends to go wrong with the Chat SDK × Claude Managed Agents quickstart, and where is it written down?**

The gotchas are in the project's `skill.md`, alongside an ordered checklist and a debugging table. It covers:

- the awaited handler, and why fire-and-forget dispatch breaks on the web adapter
- preview reconciliation
- sessions as state, and the `ownedSession` check on conversation IDs supplied by the browser
- `getUser` as the single auth boundary for all four API routes
- the card that is never stored, and its strict client-side validation
- the per-organization gate on streaming
- proxies reaping the held HTTP response that carries the reply